**Example values from List Service Accounts**

The example account returned by `GET /v1/organizations/service_accounts`, the beta List Service Accounts endpoint of the Claude API, is named `"ci-deploy-bot"`. Its `type` is `"service_account"`, its `organization_role` is `"admin"`, and its `id` is `svac_01SDCCSbTxrXDpWc1phhtcfK`, which begins with `svac_`. Those four fields, taken from the larger object:

```json
{
  "id": "svac_01SDCCSbTxrXDpWc1phhtcfK",
  "name": "ci-deploy-bot",
  "organization_role": "admin",
  "type": "service_account"
}
```